**`FIELDS(ALL)`, `FIELDS(CUSTOM)` and `FIELDS(STANDARD)` in SOQL**

`FIELDS(ALL)`, `FIELDS(CUSTOM)` and `FIELDS(STANDARD)` are field-list expressions in SOQL, Salesforce's query language, which has no `SELECT *`. Each one expands to a group of fields. The `ALL` and `CUSTOM` forms require the result set to be bounded to 200 rows or fewer, either with `LIMIT 200` or with an `Id IN (...)` list. The `STANDARD` form has no such cap. The Salesforce reference in Anthropic's claude-tag-plugins repository marks them as for exploration only.

```
SELECT FIELDS(ALL) FROM Account LIMIT 200
SELECT FIELDS(STANDARD) FROM Account
```